**How many slow replies justify paying more up front?**

A team running an IT helpdesk chatbot on Claude Sonnet 5.5 finds that one turn in ten follows a pause while an employee restarts a laptop, long enough to outlast 5 minutes but under an hour.

Their choice is between the prompt cache's 5-minute default and its 1-hour duration, which is dearer to write. Worked out from token counts, break-even is about 1 paused turn in 30 on Claude Sonnet 5.5 and Claude Opus 5.5. Prices put other models in the same range, since all current models share the cache-write multipliers. The working threshold of 1 in 20 therefore includes a margin.

Anthropic's Claude Sonnet 5.5 test found the two durations about equal at 1 paused turn in 20, within run-to-run variation. At 1 in 10, the 5-minute setting cost 54% more, so plain 5-minute caching is the wrong pick for this helpdesk.